**Q: My loop re-reads the container ID from every response and it sometimes ends up empty. What's the right way to track it?**

Update the stored value only when a response has a `container`. In a manual Claude API loop, a later response may come back without that field even though an earlier one had it, from code execution or from the web tools' dynamic filtering. In that case, hold on to the last `container.id` you received and keep sending it as the `container` parameter on the requests that follow. Replacing it with an empty value means the ID is no longer sent, so a turn resumed after `pause_turn` would run in a new container without the files written before the pause.